**The `applyHostContext` pattern for MCP Apps in TypeScript**

`applyHostContext` is a small function the app defines to apply Claude's theme, style variables and fonts with helpers from `@modelcontextprotocol/ext-apps`. It accepts `Partial<McpUiHostContext>` and calls each helper only when its field is present, since updates carry only the fields that changed. It runs on every `hostcontextchanged` event and once after connecting.

```ts
import {
  App,
  applyDocumentTheme,
  applyHostFonts,
  applyHostStyleVariables,
  type McpUiHostContext,
} from "@modelcontextprotocol/ext-apps";

function applyHostContext(ctx: Partial<McpUiHostContext>) {
  if (ctx.theme) applyDocumentTheme(ctx.theme);
  if (ctx.styles?.variables) applyHostStyleVariables(ctx.styles.variables);
  if (ctx.styles?.css?.fonts) applyHostFonts(ctx.styles.css.fonts);
}

const app = new App({ name: "my-app", version: "1.0.0" });

app.addEventListener("hostcontextchanged", (changed) => applyHostContext(changed));

await app.connect();
const initial = app.getHostContext();
if (initial) applyHostContext(initial);
```